**Field reference: the tunnel controls in a Claude Managed Agents session**

The Claude Console can attach an MCP tunnel (research preview) to a Managed Agents agent, giving it a route to a private MCP server. The controls appear while you create a session on the Sessions page, `platform.claude.com/sessions`.

| Control | What it does |
| --- | --- |
| **Create new agent** | Selecting it lets you edit the MCP server list. |
| **MCP server** (under **MCP servers**) | Clicking it gives you the dropdown in which you select the tunnel. |
| **Subdomain** | It takes the subdomain that your proxy routes to a specific MCP server. |
| **Path** | It takes the path that the upstream MCP server expects. |
| **Resolves to** | This line displays the exact URL. |

*What the dropdown lists.* Tunnels come first and the public connector catalog follows. Two conditions put a tunnel in the list: it is in the same workspace as the session, and at least one of its certificates is active.

*Filling in Path.* The tunnel has no path of its own. The proxy, Anthropic's routing component that runs inside your network, hands the path to the upstream server without altering it. FastMCP serves its `streamable-http` transport at `/mcp`, while other servers might use `/` or something custom, and the server's own documentation has the answer.

*Example.* With `docs` as the subdomain and a FastMCP `streamable-http` server behind it, enter `/mcp` as the path, then confirm on **Resolves to** that the host is `docs.<your-tunnel-domain>` and the path is `/mcp`.

*Reachability.* The agent can reach the server once the tunnel is active, which requires an active CA certificate and a connected tunnel stack (cloudflared and the proxy).